**Honoring user preferences in a distributed command**

To let users adjust a distributed Claude Code slash command, an author can state default settings in the command and look for an optional per-user file whose YAML frontmatter supplies preferences. If no such file turns up, the command falls back to its defaults and explains how to customize:

```bash
echo "Using default configuration"
echo "Create .claude/plugin-name.local.md to customize"
```

This pattern, with the file placed at `.claude/plugin-name.local.md`, is shown in the marketplace-considerations reference of the command-development skill in the plugin-dev plugin (anthropics/claude-plugins-official).